**Error: `fallback_credit_token: does not belong to this organization`**

This 400 `invalid_request_error` says that a fallback credit retry was sent by another organization than the one whose request was refused.

```text
fallback_credit_token: does not belong to this organization
```

Fallback credit, in beta under `fallback-credit-2026-07-01`, uses a token from a refusal so that a retry on another model doesn't pay to cache the conversation again. Resend the retry with the same credentials as the refused request. On Amazon Bedrock and Claude Models on Google Cloud (Google managed), the last words of the message are `this account`.